**What `compaction.triggers` overrides**

`compaction.triggers` replaces the default compaction point of individual models on a self-hosted Claude Managed Agents server. For each model ID that it lists, it gives the context size, in tokens, at which a turn on that model compacts its history. The default is about 90% of each model's context window. A value can't be lower than `50000`, and every listed model must support compaction. The setting exists only in the YAML settings file.